A plain call to list a Claude workspace's rate limits shows only the overrides stored for that workspace, so everything it inherits from the organization is missing. To read overrides and inherited organization values together in one request, add `include_inherited=true` to `/v1/organizations/workspaces/{workspace_id}/rate_limits`, an endpoint of the Admin API's Rate Limits API. Leaving the parameter off is the same as sending `false`. It must be a boolean, and the API answers anything else with a 400 error.